Read-only FactSet and Daloopa connectors are granted to a single tier of the Earnings Reviewer managed-agent template in Anthropic's `anthropics/financial-services` repository; the other two tiers have none. The tier holding them is kept away from untrusted transcripts and press releases, and its toolset consists of `Read`, `Grep`, `Glob` and `Agent`. The template's README labels it `model-updater` / Orchestrator.